Claude's file creation feature handles what Anthropic calls cross-format work, meaning that material supplied in one form comes back in another. Anthropic's September 9, 2025 announcement gave three examples. An uploaded PDF report becomes PowerPoint slides, shared meeting notes become a formatted document, and uploaded invoices become organized spreadsheets with calculations.